Matching version numbers misled the developer of a solar-panel layout tool. The tool runs on Claude Sonnet 5.6 through Microsoft Foundry (hosted on Azure), pausing to reason after each roof-measurement lookup. He assumed that Claude Opus 5.6 would be a drop-in swap, since both names end in 5.6.

The pause is interleaved thinking, reasoning that occurs between tool calls. On Microsoft Foundry (hosted on Azure), Claude Sonnet 5.6 has it Available through the Messages API, but Claude Opus 5.6 is not listed. Within Microsoft Foundry, Claude Opus 5.6 appears for this feature only under the option hosted on Anthropic.

He has two routes. Moving to Microsoft Foundry (hosted on Anthropic) gives him Claude Opus 5.6 with Available status. Staying on the Azure-hosted option, the Opus models listed as Available are Claude Opus 5.5, Claude Opus 5 and Claude Opus 4.8.